**Glossary: the vocabulary of a multiagent roster in Claude Managed Agents (beta)**

These terms apply to agents whose `multiagent` block has the type `multiagent_20261001`. That type needs the `managed-agents-2026-04-01` beta header, which the SDK sets automatically. Amazon Bedrock accepts only the older `coordinator` type.

**Coordinator.** The agent that hands work to other agents inside one session.

**Roster.** The list of agents the coordinator can call on, written in `multiagent.subagents.predefined_agents`. It holds at most 20 entries, meaning 20 unique agents. The cap counts distinct agents, and the coordinator may spawn several copies of any one of them.

**String shorthand.** A roster entry that is only an agent ID, such as `"agent_abc123"`. It references the latest version of a stored agent.

**Agent reference.** A roster entry in object form, `{type: "agent", id, version?}`, where `version` is optional.

**Self entry.** The entry `{type: "self"}`, which allows the coordinator to spawn copies of itself. All three entry shapes can sit together in one list.

**`list_agents`.** A delegation tool on the coordinator's thread that shows the roster.

**`send_to_agent`.** The second delegation tool on that thread. It assigns a task to a member or sends the member a message.

**Advisor.** A model that the agent consults mid-turn. It has its own `advisor` member in the `multiagent_20261001` block and is never listed in `subagents.predefined_agents`. Advisor models are not available on Amazon Bedrock.

**One level of delegation.** The rule that roster members cannot be coordinators themselves. When a roster names an agent that has `multiagent` set, of type `multiagent_20261001` or the older `coordinator`, the `agents.create()` or `agents.update()` call fails with a validation error. The hierarchy is never flattened silently.